**`claude self-hosted-runner --configure-git`**

The `--configure-git` option of Claude Code's self-hosted runner was improved in version 2.1.257 (September 1, 2026):

```
claude self-hosted-runner --configure-git
```

It now also enabled git push negotiation. As a result, the first push of a new branch from a stale clone uploaded only the new commits instead of the whole tree.